Family historians give a genealogy agent an ancestor's name and wait while it searches census indexes, ship manifests and parish records through tools. The screen stays quiet for so long that some users assume it has frozen. The developer is testing the agent on both Claude Fable 5.1 and Claude Fable 5.2 through the Claude API.

Both models can be sparing with progress updates, the short messages that tell a user what is happening. Claude Fable 5.1 tends to write few of them during long tool-calling turns, and Claude Fable 5.2 sometimes writes few during long runs of tool calls.

On Claude Fable 5.1, first remove any instruction that holds updates back, such as a line telling it to stay silent until finished, and then ask for updates explicitly. On Claude Fable 5.2, ask for regular updates. For example:

```text
While searching, regularly tell the user which records you checked and what comes next.
```